**Recognizing and using an `fdrl_` ID**

An identifier such as `fdrl_01SDCCSbTxrXDpWc1phhtcfK` names a workload identity federation rule in the Claude API, and the `fdrl_` prefix is what marks it as one. To retrieve that rule, the string goes at the end of the URL:

```
GET /v1/organizations/federation_rules/fdrl_01SDCCSbTxrXDpWc1phhtcfK
```

The call is authorized by an `org:admin` OAuth access token, not an Admin API key. That final URL segment is the single path parameter of Get Federation Rule, called `federation_rule_id`.